**Moving a tool from the Messages API to Managed Agents**

A developer who already passes a tool in each Messages API request will find an event-based exchange in Claude's Managed Agents. The declaration belongs on the agent, where its `type` is `"custom"`. Calls come in as events named `agent.custom_tool_use`, in place of `tool_use` blocks in a response. Once a call is allowed, its result goes back as an event too, and that reply is named `user.custom_tool_result`.